`workSecret` (TypeScript), `WorkSecret` (Go), and `work_secret` (Python) pass a work item's per-session secret to the SDK method that handles the item: `handleItem()`, `HandleItem()`, or `handle_item()`. In self-hosted Claude Managed Agents workers (beta), the method needs this secret to mount the session's memory stores. A handler that claims items itself must supply it; a worker polling with `run()` (`Run()` in Go) has it already. In Python:

```python
await client.beta.environments.work.worker(workdir="/workspace").handle_item(
    work_id=work.id,
    environment_id=environment_id,
    session_id=work.data.id,
    environment_key=environment_key,
    work_secret=work.secret,
)
```